**How renaming a Slack channel changes Claude's access**

Renaming a Slack channel can add or remove what Claude is able to reach there. With an `inc-*` pattern in place, a channel renamed to start with `inc-` receives that pattern's bundle, while one renamed away from the prefix drops it unless a rule matching the new name still supplies it. New threads show the full effect. The channel ID stays out of the decision, because Claude Tag channel rules match on the channel's name.